**`plugin.json` in a Plugins API upload**

`plugin.json` is the manifest file, and a plugin or version uploaded through the Claude Enterprise Plugins API must contain exactly one, at `.claude-plugin/plugin.json`. It has to declare `name`, which holds up to 64 characters drawn from lowercase letters of any alphabet, digits and hyphens. Uppercase letters, spaces, underscores and other punctuation are rejected. `displayName` may be up to 64 characters and `description` up to 500.

```json
{
  "name": "release-notes",
  "displayName": "Release Notes",
  "description": "Drafts release notes."
}
```